**What am I allowed to do to the history while an async compaction is in flight?**

*Running background compaction on the Claude API. While the summary is pending, can I trim an old message, or fire a second compaction if the chat grows fast?*

Neither. During background compaction (beta, header `compact-2026-09-04`), the conversation proceeds on its full history, and appending each new turn is the change you make to it. Leave every message that is already in the history unedited. Hold off on a second compaction request until the pending one is resolved, meaning its summary block has been swapped into the history or the request has failed. After either outcome, nothing is pending and you can start a new one.